**Starting a check from the activity panel**

Suppose Claude has just finished running analysis code in a chat, using the scientific research tools of Claude Science, and the user wants that work checked. The place to go is the chat's activity panel. From there the user runs the Reviewer, which has Claude check what it did. This step follows the code run, since the Reviewer is used after Claude has run code with Claude Science.